**Q: Can I set the `auto` permission policy once instead of per tool? (Rust, Managed Agents)**

**A:** Yes, set it in the agent toolset's default config. With the Anthropic Rust SDK's beta Managed Agents types, you build a `BetaManagedAgentsAgentToolsetDefaultConfigParams`, call `.permission_policy(...)` on it with `BetaManagedAgentsPermissionPolicy::auto()`, and pass it to `.default_config(...)`:

```rust
use anthropic::types::beta::agents::{
    BetaManagedAgentsAgentToolset20260401Params,
    BetaManagedAgentsAgentToolsetDefaultConfigParams,
    BetaManagedAgentsPermissionPolicy,
};

let toolset = BetaManagedAgentsAgentToolset20260401Params::new()
    .default_config(
        BetaManagedAgentsAgentToolsetDefaultConfigParams::new()
            .permission_policy(BetaManagedAgentsPermissionPolicy::auto()),
    );
```

That makes `auto` the toolset's default permission policy. Attach the toolset with `.add_tool(toolset)` on your `AgentCreateParams`. Under `auto`, a tool call can pause for your approval, so the application's event-streaming loop has to be ready to answer.